`cleanup()` is the Zoom Probe SDK call to make on route or page teardown, according to the Zoom plugin's troubleshooting guide in Anthropic's knowledge-work-plugins repository. It is one of three checks for residual resource usage after diagnostics, whose symptoms are a camera indicator that remains active and memory or network usage that persists after leaving the page. The other two checks are calling `stopToDiagnoseVideo` and/or `releaseMediaStream`, and calling `stopToDiagnose` on early exit.

```
cleanup()
```